Priya coordinates events for a trade association, and she is tired of asking an AI a question, copying the answer out of a chat window and pasting it into the planning documents on her drive. She wants to describe an outcome and get the finished files back.

Claude Cowork, Anthropic's product for handing tasks to Claude, is built around that pattern. Priya gives it a goal and picks the folders and tools it should use. Cowork then works directly inside those folders and tools, runs the task, and delivers the result for her to review. Because the work happens where her files already are, the step of copying from a chat or pasting into files goes away. She can also steer the task from anywhere while it runs.